**Q: How would Claude know what text to replace if I only name the broken file in my prompt and never paste its code?**

It reads the file first. Take `claude-opus-5-6` with the text editor tool (`text_editor_20250728`), asked to fix a syntax error in `primes.py`. Its opening move is a `view` call on that path. Your application returns the contents, Claude spots the `for` loop in `get_primes` that lacks a colon, and only then does it request an edit with `str_replace`:

```json
{
  "command": "str_replace",
  "path": "primes.py",
  "old_str": "    for num in range(2, limit + 1)",
  "new_str": "    for num in range(2, limit + 1):"
}
```

So the fix takes two tool calls, a read and then an edit, and your code runs each one and sends its result back. `old_str` has to match the file exactly, indentation included.